To obtain a JWT-SVID identity token in Python without spiffe-helper, a workload requests one from the SPIRE Agent for the audience `https://api.anthropic.com`, passed inside a set of strings. Returning `svid.token` from a function makes it usable as the Anthropic Python SDK's token provider for the Claude API. The connection to the socket given by `SPIFFE_ENDPOINT_SOCKET` is made by py-spiffe's `JwtSource` class, imported from `spiffe`.

```python
from spiffe import JwtSource

AUDIENCE = "https://api.anthropic.com"
jwt_source = JwtSource()


def fetch_jwt_svid() -> str:
    svid = jwt_source.fetch_svid(audience={AUDIENCE})
    return svid.token
```